**Testing the Claude Code webhook channel, I expected to approve the file listing, but the prompt I got was for `mcp__webhook__reply`. Bug?**

That's the intended behavior. In the permission relay test for the `webhook.ts` channel (a research preview MCP server that pushes events into Claude Code), you ask Claude to list files. That action is read-only, so it runs with no approval. The dialog comes later, when Claude calls the channel's `reply` tool to send its answer back. With the session in manual mode, it opens first in your local Claude Code terminal, and a moment afterward the prompt for `mcp__webhook__reply`, including the five-letter request ID, arrives in the `/events` stream.